Prose is not the format wanted from subagents in Anthropic's example of an orchestration mode on the Claude API, the session setting where substantive tasks are handed to parallel subagents by default. The example wants their results as structured JSON. To get that, it equips the subagents with a tool for reporting results, and that tool is named `report_findings`.